When payroll is due April 15 and low-band inflows through April 14 are USD 0, the business faces a payroll crunch, and the recommendation is to confirm receivables timing with the customers before April 14. When a customer that historically pays 18 days late has an Apr 10 invoice shift to April 28, after payroll, that is late-payer risk. Both flags use sample data and form the Step 5 output in the worked example of the cash-flow-snapshot skill, in Anthropic's Small Business plugin.